An office manager asks Claude in Chrome to clear out a cluttered webmail inbox. Claude sorts messages steadily, then stops and asks before emptying the trash. He had expected it to finish unattended and considers switching to a looser permission mode.

Changing modes won't remove that request. Claude in Chrome has three permission modes (Manually approve, Automatically approve, and Skip all approvals), and regardless of which is selected, Claude requires explicit user permission for these actions:

- Modifying permissions settings
- Granting authorizations
- Inputting potentially sensitive information into websites
- Permanent deletions, meaning emptying trash or deleting emails, files, or messages

Emptying the trash is a permanent deletion, so he needs to be available to review the request and give permission himself. Claude in Chrome is available on Pro, Max, Ultra, Team and Enterprise plans.